**Q: In C#, `new AnthropicGoogleCloud()` is what I copied from a TypeScript example. What's the right class for Claude Models on Google Cloud (Anthropic managed)?**

The C# class has `Client` on the end: `AnthropicGoogleCloudClient`. The shorter name `AnthropicGoogleCloud` belongs to the Python and TypeScript SDKs. Add the package first:

```bash
dotnet add package Anthropic.GoogleCloud
```

Then bring in the namespace, which matches the package name, and construct the client:

```csharp
using Anthropic.GoogleCloud;

var client = new AnthropicGoogleCloudClient();
```

This client connects to the Anthropic-operated Claude API through a Google Cloud project, with Google credentials and Google Cloud Marketplace billing. It is in beta, as are this platform's clients in the other languages, so use the latest release of the C# SDK.